**Are plugin release notes stored under our own encryption key?**

*We run Claude Enterprise with a customer-managed encryption key, and I upload plugins through the Plugins API. My understanding was that only the uploaded files are encrypted with it and all the metadata sits outside. Is that right?*

No, part of the metadata is covered too. In an organization that uses a customer-managed encryption key, the key encrypts each plugin version's files plus five fields of that version:

- `display_name`
- `description`
- `manifest_version`
- `release_notes`
- `components`

Your release notes are therefore encrypted with the key. The list is worth remembering because these are the same five fields that the Plugins API returns as `null` while the key is unavailable. Every other field is returned as usual during that time.